**From approval request to execution: what must be true**

Before a gated custom tool, such as one that issues refunds, executes in a Claude Managed Agents session with async tools, the Python reference client wants three facts. First, the `user.tool_confirmation` event echoed by the server has `result == "allow"`. Second, no result exists for the call yet, meaning that its ID is absent from the `closed` set. Third, the approval came from this client, which its own `approved` set records. Failing the third produces an error result containing "this client didn't approve the call" in place of a tool run. These checks apply to calls whose `evaluated_permission` is `ask`.